Ben, a hobbyist on Claude Max, built a birdwatching log that asks Claude to tidy up his field notes. Late in the month its requests stopped working. He never added a card on Claude Platform, and now he's checking whether his subscription was charged for overage.

His monthly API credits ran out. When the linked Claude Console organization has no other credits, API requests stop until the next monthly credits arrive. This holds for Max, Ultra, and Team plans, and the usage is never charged to the Claude plan, so Ben's subscription bill shows nothing extra for it.

He has two ways forward. He can wait for the next credits, which arrive shortly after his plan payment goes through. To keep going sooner, he can buy credits or turn on auto-reload in the Claude Console.